**A colleague who did the Claude Academy K-12 course keeps mentioning "de-socialization" alongside dependency and bias. I can guess at them, but what do they mean in that course?**

All three are ethical tensions from the ethics lesson of AI Fluency for K-12 Educators. De-socialization is the worry that AI displaces human interaction, collaboration or relationship-building. Dependency concerns the students' own thinking: reliance on AI may take the place of thinking they need to do themselves. Bias refers to AI reinforcing narrow perspectives, stereotypes or inequities that already exist. The course poses each one as a question about when it might happen, and educators choose one or two tensions to reflect on for their own setting.